**Q: I assume the National Domestic Workers Alliance decided it wanted an AI product first and then went looking for a use. Right?**

A: Not according to Alistair Stephenson, Chief Strategy and Impact Officer at the National Domestic Workers Alliance (NDWA). He told Anthropic that, nearly two years before their conversation, NDWA gathered a cohort of members from its home care council and visited San Francisco to meet technology leaders. The group arrived with questions about the opportunities and the harms of AI for domestic work. Stephenson said NDWA went through "a robust process of research, worker organizing, and governance just to get to the question," and did not presuppose that AI was a silver bullet. Core AI principles came out of that process.